Someone who programs proficiently in Python, knows the basics of handling JSON data and has access to an Anthropic API key meets every listed requirement for the Claude Academy course on integrating Claude into applications through the Claude API. Those three items are what a learner should have in place before starting "Building with the Claude API", a course that Claude Academy says will be retired soon.